# Meeting Minutes: Planning Around the Claude Opus 4.5 Retirement

**Present:** platform lead, two backend engineers, product manager.

**Item 1: Is the summarizer broken?** The product manager had seen Claude Opus 4.5 marked "Deprecated" and asked whether calls were failing. They are not. For Claude Opus 4.5, that status means the model still functions but Anthropic no longer recommends it. The named successor is Claude Opus 5.6, the current Opus model.

**Item 2: How long is the window?** The platform lead listed the lifecycle dates. Claude Opus 4.5 came out on November 24, 2025, carries a deprecation date of November 23, 2026, and retires on January 22, 2027. Sixty days separate the last two dates, so the team set its internal cutover well ahead of January 22.

**Item 3: Does staying save money?** Not on the base rate per million tokens (MTok). Claude Opus 4.5 bills $5 for input and $25 for output. Claude Opus 5.6 bills $4 and $20, Claude Sonnet 5.6 bills $2 and $10, and Claude Haiku 5.5 starts from $0.10 and $0.50. Claude Fable 5.2, at $8 and $40, is the one current model that costs more.

**Item 4: An unset parameter.** One engineer noted that the summarizer never sets the effort parameter. On the Claude API, Claude Opus 4.5 defaults to `high`, as Claude Fable 5.2 does, while Claude Opus 5.6, Claude Sonnet 5.6 and Claude Haiku 5.5 default to `medium`. Changing only the model ID to Claude Opus 5.6 would therefore change the effort level as well.

**Actions:**
- Read the Claude Opus 5.6 migration guide's part on moving from Claude Opus 4.5.
- Choose an effort level deliberately and record it.
- Compare summaries from both models before the cutover.